**`allowedEgressHosts` and Web Fetch**

`allowedEgressHosts` is the egress allowlist for Claude Desktop on third-party (3P). In the Claude tab, the app checks each request from Web Fetch, the built-in tool that retrieves a URL, against this list before sending it, and redirect targets are checked as well. While the key is unset or empty, the Claude tab refuses every fetch. One arrangement is exempt: when the organization routes Web Fetch through its own MCP server, that server makes the requests and `allowedEgressHosts` doesn't limit them.